A market-research firm tags thousands of survey answers with Claude in bulk jobs. An analyst needs the finished tags, so a developer has been downloading the output herself and emailing it over each morning. She assumed read-only access would show the analyst only a job's details and not its output.

On Claude Models on Google Cloud (Anthropic managed), those bulk jobs are message batches, and a single IAM permission, `messageBatches.get`, covers both needs:

- `GET /v1/messages/batches/{message_batch_id}` reads the batch's metadata.
- `GET /v1/messages/batches/{message_batch_id}/results` downloads its results.

All three predefined roles hold `messageBatches.get`: `roles/claude.admin`, `roles/claude.user` and `roles/claude.viewer`. Granting the analyst `roles/claude.viewer` on the Google Cloud project lets him fetch results directly. He still couldn't create, cancel or delete a batch, since those permissions belong to Admin and User only.